The one computer at a community radio station does everything: it runs the agent's scripts and also holds the Anthropic API key. Replacing the overnight playlist needs the station manager's approval, and separating the key from the scripts is not an option.

In Claude Managed Agents, approval of a paused (`ask`) tool call travels as a `user.tool_confirmation` event. The TypeScript reference custom tool loop accepts the first processed one from any sender, so a script that can use an API key, a Claude API access token or a self-hosted worker's cloud credentials can approve itself. Keeping those away from scripts is the preferred fix.

When that can't be done, a processed confirmation is not enough reason to run the tool. The client follows two rules:

1. Record the manager's answer before sending the confirmation.
2. Run the `ask` call only if that record allows it.